**Q: Our clinic handbook already covers most of this. Will the legal-clinic setup make me retype it all?**

It is written to avoid that. The cold-start-interview skill, the setup interview for the legal-clinic plugin in Anthropic's claude-for-legal repository, tells Claude to assume the answer already exists somewhere. When a question concerns material that is probably written down, such as a handbook, playbook, escalation matrix, style guide or jurisdiction list, Claude is to ask for a link or a pasted document before asking you to type it from memory. For anything longer than a sentence, the default ask is "Paste a link or a doc, or give me the short version."